CloudTrail's **Event history**, viewed in `us-east-2`, lists each time Anthropic assumes an IAM role for your Amazon S3 customer-owned storage bucket (Enterprise Frontier Safeguards, beta). It displays one AWS region at a time and retains these records for 90 days without setup. Every record has a source identity naming the kind of work, and later calls in the session carry it too. Object reads, writes, and deletes aren't shown, as they're S3 data events. To record those, turn on data event logging for the bucket; AWS charges for it.